A physician with an early idea for a drug study wants to look at comparable trials but isn't ready to commit to writing a whole protocol. The clinical-trial-protocol skill in Anthropic's anthropics/healthcare GitHub repository puts that choice at the very start. When invoked, it tells Claude to display a welcome menu, then stop and wait for the user to select 1, 2 or 3.

Option 1, Research Only, covers Steps 0-1 (collecting intervention information and researching trials and FDA guidance) and sets `execution_mode = "research_only"`. Option 2, Full Protocol, covers Steps 0-5 and sets `execution_mode = "full_protocol"`. Option 3, Exit, ends with the message "No problem! Restart the skill anytime to continue." The physician picks 1, which leads to a research summary as a markdown artifact.